**Q: How do I initialize a Zoom Apps SDK app for Zoom Mail, and how can I tell it's actually running in the mail tab?**

Call `sdk.config` and read `runningContext` from the response. The Zoom Mail reference in the partner-built Zoom plugin for Claude does it like this, with `sdk` pointing at the SDK's global object:

```javascript
let sdk = window.zoomSdk;

async function init() {
  try {
    const configResponse = await sdk.config({
      popout: true,
      capabilities: ['insertContentToMailActiveEditor'],
      version: '0.16'
    });
    console.log('Running in context:', configResponse.runningContext);
  } catch (error) {
    console.error('Not running inside Zoom client:', error);
  }
}
```

When the app runs in Zoom Mail, `runningContext` is "mailTab". The example treats an error thrown by the call as a sign that the app is not running inside the Zoom client at all, and logs it that way.